**A colleague says mid-conversation system messages are a beta that any Claude model accepts once you opt in. True?**

Your colleague has both halves backwards. There is nothing to opt into: the feature, a `{"role": "system", ...}` entry placed inside `messages`, needs no beta header, and in the Anthropic Python SDK you send it with the regular `client.messages.create`. The gate is the model. Only some Claude models accept these entries, and a request to any other model fails with HTTP 400 and this error:

```
role 'system' is not supported on this model
```

That text tells you the model you named lacks support, so adding a header is not the fix. The request has to name a model that supports mid-conversation system messages.